**Glossary: where scvi-tools preparation puts things in an AnnData object**

The data preparation reference of the scvi-tools skill in Anthropic's Bio-Research plugin uses several parts of an AnnData object, `adata`. In the code, `sc` is scanpy.

**`adata.raw`.** One place to look for raw counts when `adata.X` appears normalized. If it exists, `adata = adata.raw.to_adata()` makes it the working object.

**`adata.layers`.** The other place to look. A check of `'counts' in adata.layers` reveals a counts layer, which is then named in the `setup_anndata` call that registers data for the model.

**`adata.var['mt']`.** A per-gene flag for mitochondrial genes. It is true for names that start with the human prefix `MT-` or the mouse prefixes `mt-` and `Mt-`. The flag feeds `sc.pp.calculate_qc_metrics(adata, qc_vars=['mt'], inplace=True)`, which is how the mitochondrial percentage is calculated.

**`adata.var['highly_variable']`.** The mark for highly variable genes. With single-batch data it is computed on a copy, `adata_hvg`, that is normalized for this purpose alone, using the `"seurat"` or `"cell_ranger"` flavor, and then transferred back:

```python
adata_hvg = adata.copy()
sc.pp.normalize_total(adata_hvg, target_sum=1e4)
sc.pp.log1p(adata_hvg)
sc.pp.highly_variable_genes(adata_hvg, n_top_genes=2000, flavor="seurat")
adata.var['highly_variable'] = adata_hvg.var['highly_variable']
```

**`adata.obsm["protein_expression"]`.** The home of protein counts in CITE-seq data prepared for totalVI. They form a numpy array kept apart from the RNA in `adata.X`, and the setup call names the key:

```python
scvi.model.TOTALVI.setup_anndata(
    adata,
    layer="counts",
    batch_key="batch",
    protein_expression_obsm_key="protein_expression"
)
```